Validate Plugin Marketplace Archive, in the Plugins API for Claude Enterprise organizations, treats plugin sources located outside the uploaded marketplace according to their host. Sources on GitHub are fetched anonymously, so a private one shows up in the report as not found or as needing a GitHub sign-in. Sources on any other host are not fetched during validation; the report notes that they will be checked when the marketplace actually synchronizes into claude.ai.